Before tidying an AWS account, cloud engineer Sunita wants to know which KMS keys and IAM roles her company's Anthropic organization refers to. So far she has been guessing from resource names.

The Claude API's List External Keys endpoint, `GET /v1/organizations/external_keys`, returns the organization's external key configs, and its example response includes a `provider_config` object. For the AWS key in that example, the object reads:

```json
{
  "kms_arn": "arn:aws:kms:us-east-1:111122223333:key/abcd1234-5678-90ab-cdef-000011112222",
  "type": "aws",
  "region": "us-east-1",
  "role_arn": "arn:aws:iam::111122223333:role/anthropic-cmek"
}
```

The `type` value `"aws"` marks the provider. An ARN is an Amazon Resource Name, the identifier AWS gives a resource: `kms_arn` holds the ARN of an AWS KMS key, and `role_arn` holds the ARN of an IAM role. The `region` field shows `"us-east-1"`. Sunita collects both ARNs from each AWS entry and matches them against her account.